"Compiler keeps rejecting the function I pass to `toolrunner.NewBetaToolFromJSONSchema`. I'm writing a `send_email` tool that needs approval, and my function takes a string and returns a string. What shape does it expect?"

The Go SDK's tool runner (beta) expects a handler that takes a context plus a typed input struct and returns a content union plus an error. It is the third argument, after the tool's name and description:

```go
type SendEmailInput struct {
    To string `json:"to" jsonschema:"required"`
}

sendEmailTool, err := toolrunner.NewBetaToolFromJSONSchema("send_email", "Send an email",
    func(ctx context.Context, input SendEmailInput) (anthropic.BetaToolResultBlockParamContentUnion, error) {
        if !approved(input.To) {
            return anthropic.BetaToolResultBlockParamContentUnion{}, fmt.Errorf("denied by the user: %s", input.To)
        }
        if err := sendEmail(input.To); err != nil {
            return anthropic.BetaToolResultBlockParamContentUnion{}, err
        }
        return anthropic.BetaToolResultBlockParamContentUnion{
            OfText: &anthropic.BetaTextBlockParam{Text: "sent to " + input.To},
        }, nil
    },
)
```

The schema is generated from the struct tags. `approved` and `sendEmail` are your own functions, and `approved` must tolerate parallel calls.